Ray owns a machine shop whose job-tracking software can't be reached from outside. An acquaintance suggests a script that reads the data off the screen, and Ray wonders whether Claude will build one.

Anthropic's small-business plugin steers elsewhere. The build-connector skill's discovery guide holds that an honest no with a workaround is more useful than a fragile screen-scraping build the owner cannot maintain. Its sample reply for a system with no API and no Zapier listing reads:

```
Straight answer: JobBoss on-premise has no API and isn't on Zapier. Nothing
clean here.

Two things that would work:
  - It can export to CSV manually. If you drop that file weekly, everything
    downstream works from it.
  - There's a scheduled report feature that emails a PDF. Messier to parse,
    but automatic.

The CSV is more reliable. Want to try that?
```

The reply offers both workarounds and recommends the weekly CSV as the more reliable one.